A developer at a recruiting firm builds her web apps with Vite and needs the first few lines that get a candidate into a custom interview room powered by Zoom.

The `build-zoom-video-sdk-app` skill in the Zoom plugin (Anthropic's knowledge-work-plugins repository) has a web quick start for projects using a bundler such as Vite or Webpack. The Zoom Video SDK comes from npm as `@zoom/videosdk`. She imports it, creates a client, initializes it and joins a session:

```javascript
import ZoomVideo from '@zoom/videosdk';

const client = ZoomVideo.createClient();
await client.init('en-US', 'Global', { patchJsMedia: true });
await client.join(topic, signature, userName, password);
```

Here `topic` is the session identifier, a string she chooses, and `signature` is the JWT used for authorization. Only after `join()` can she call `client.getMediaStream()` to start video and audio.